Mei, a product manager, has written down which channels her morning-brief agent reads, where it posts and how long the brief may be. She wonders whether a message in one of those channels could talk the agent into rewriting her settings.

In the daily-brief quickstart for Claude Managed Agents, it cannot. Her rules live in `preferences.md` inside a memory store named `preferences`, and that store is mounted read-only at the filesystem level. The agent reads it at the start of every run and has no way to edit it. To change a rule, Mei edits the file herself and seeds it again:

```bash
scripts/seed-preferences.sh preferences.md
```

The README adds one warning for her side: when she reviews `proposals.md`, she should treat it as untrusted text.